**How a `managedMcpServers` entry covers plugin servers**

An entry in `managedMcpServers`, the key for org-pushed MCP servers in Claude Desktop on 3P (third-party), also governs a plugin's server that has the entry's URL or name. That plugin server follows the entry instead of `orgPluginSettings`, even if the entry sets no `toolPolicy`. Two kinds of entry have conditions: a built-in entry (one that sets `server`) applies only when it has a `toolPolicy`, and a local entry applies only where it has a `command`.